**The `web_search` config block**

`items.tools.agent_toolset_20260401.configs.web_search` describes an agent's web search tool configuration in the `anthropic_beta_agents` data source of the Anthropic Terraform provider, a public beta provider for managing Claude Managed Agents resources as code. It has five attributes, all read-only. Two are lists of strings for domains and one is a Boolean. `permission_policy` is the permission policy for tool execution, and `user_location` is the approximate user location for search result localization.

```
allowed_domains    (List of String)
blocked_domains    (List of String)
enabled            (Boolean)
permission_policy  (Attributes)
user_location      (Attributes)
```